**Worked example: a quarterly revenue analysis bound for executives**

An analyst has finished a quarterly revenue analysis. The `/validate-data` skill in Anthropic's Data Analyst plugin advises running it before any high-stakes presentation or decision, and it offers this situation as one of its example uses:

```
/validate-data Review this quarterly revenue analysis before I send it to the exec team: [analysis]
```

The skill's magnitude or "smell test" checks apply to the key numbers. Revenue should be in the right order of magnitude versus known annual recurring revenue (ARR). User counts should match known monthly or daily active user (MAU/DAU) figures. Any conversion rate in the report should lie between 0% and 100% and agree with dashboard figures.

Two cross-validation techniques suit this case. Reverse engineering rebuilds the total from its parts: per-user revenue multiplied by user count should approximately equal total revenue. Boundary checks narrow the data to one day, one user or one category to see whether those micro-results are sensible.

If validation finds issues, the skill says to fix them and re-validate. It also suggests sharing the validation output alongside the analysis to build stakeholder confidence, and it holds that even quick analyses benefit from a sanity check.

A quarterly report recurs, so the skill's version control advice matters here. The analyst saves queries and code in git or a shared docs system and notes the date of the data snapshot used. A re-run with updated data gets a record of what changed and why, and each edition links to prior versions for trend comparison.